An agency builds product-description generators for several online shops. The developer on a new furniture shop project has been given a Claude key that is not tied to a single workspace, and he needs his TypeScript service to say which workspace its requests are for. He considers adding that detail at every call site.

With the Claude API TypeScript SDK, the workspace is named once, on the client. For an API key that is not scoped to one workspace, the constructor's `defaultHeaders` option carries the `anthropic-workspace-id` header:

```typescript
import Anthropic from "@anthropic-ai/sdk";

const client = new Anthropic({
  defaultHeaders: { "anthropic-workspace-id": "wrkspc_..." },
});
```

The developer replaces `wrkspc_...` with the id of the furniture project's workspace. The value is an HTTP header set at client initialization, so his `client.messages.create` calls keep their usual parameters.